**Making MCP tool failures catchable in model-written scripts**

For a model's script to handle a failed tool call with `try`/`catch`, something has to throw an exception. A Model Context Protocol (MCP) tool error does not show up as a transport failure; the server's response is a successful one with a flag set. In programmatic tool calling, also known as code mode, the function wrappers that the host generates from tool schemas should convert such a response into a thrown exception. The flag that signals the tool error is `isError: true`.